**What does the "Testing" plugin in the Claude marketplace actually connect to?**

It connects Claude to Kobiton, a mobile testing platform. The marketplace listing describes the plugin's purpose as "Connect to Kobiton mobile testing platform - manage devices, run automation suites, and view test results." Those are its three stated jobs: managing devices on Kobiton, running automated test suites, and looking at the results of tests.

The link to the platform is a bundled Kobiton connection that talks to `api.kobiton.com`. Despite its generic name, the Testing plugin is therefore specific to Kobiton, and its skills and commands all refer to Kobiton devices, test runs or credentials.